Every sub-feature shares one answer on HIPAA in the Claude Platform beta that offers versioned agent configurations and stateful sessions, and the answer is "Not eligible". Because the status is set for all sub-features, using only a subset of them does not produce a different result. The product covered by this blanket HIPAA ineligibility is Claude Managed Agents.